**What guards belong around a partial compaction in Python, and what number tells me the reasoning survived?**

Check `stop_reason` first: any value other than `"compaction"` means the Claude API wrote no summary. This beta example on Claude Fable 5.1 assumes `history` holds two exchanges that were produced with the same `system`, betas and thinking settings, the second with a thinking block:

```python
common = dict(
    model="claude-fable-5-1",
    system="You help plan a recipe app's release. Keep answers short.",
    betas=["compact-2026-09-04", "thinking-binding-controls-2026-08-01"],
    thinking={"type": "adaptive",
              "block_binding": {"prefix_mismatch_behavior": "error"}},
)
summary = client.beta.messages.create(
    **common, max_tokens=16000,
    messages=history[:2], compaction={"type": "summarize"},
)
if summary.stop_reason != "compaction":
    raise SystemExit(f"No summary: {summary.stop_reason}")

third = client.beta.messages.create(
    **common, max_tokens=8192,
    messages=[
        {"role": "assistant", "content": summary.content},
        *history[2:],
        {"role": "user", "content": "Which day should the release go out?"},
    ],
)
print(len(third.input_transformations or []))
```

Only the first exchange is summarized, and the second is kept behind the block. A printed 0 means the kept thinking held.